**Q: Looking at the month-end checklist in Anthropic's close-management skill, I assumed the balance sheet reconciliations are all wrapped up on the second close day. Is that so?**

They only begin that day; the checklist completes them on T+3. In the close-management skill of the finance plugin in Anthropic's knowledge-work-plugins repository, close days count from T+1, the first business day after month-end. Close Day 2 (T+2) covers completing revenue recognition entries and deferred revenue adjustments, posting all remaining accrual journal entries, and completing both the accounts receivable (AR) and accounts payable (AP) subledger reconciliations. It also includes recording inventory adjustments if applicable, posting foreign exchange (FX) revaluation entries for foreign currency balances, and beginning the balance sheet account reconciliations.